**How to resolve a brand's Facebook page for QuickDesign's Spy Brands**

The QuickDesign skill, found in the claude-plugins-community repository, includes a rule for empty `quickdesign spy brands --search` results: get the user's consent through the AskUserQuestion tool, find the brand's Facebook page, then register it in the Spy Brands ad library with `quickdesign spy add <fb-input>`. Once the user has agreed, Claude tries these steps in order, moving down only when one fails.

1. **Scrape the homepage.** This is usually the cheapest route. Claude uses `WebFetch` or the `firecrawl-scrape` skill on the brand's website and looks in the page source or footer for `<a href="https://www.facebook.com/...">`.
2. **Search the web.** Claude runs `WebSearch` for "<brand-name> facebook page" and takes a `facebook.com/<slug>` result whose title matches the brand. Personal pages, fan pages and pages of other entities are skipped.
3. **Recognize a failed resolve.** A 400 error reading `Could not resolve "..." to a numeric Facebook page ID` means the Playwright probe that converts the URL's slug into an ID has given up. Claude stops trying URL variants at this point.
4. **Ask for the numeric page ID.** The user opens https://www.facebook.com/ads/library/, searches for the brand, clicks through to its ad library page and copies the `view_all_page_id=` value from the URL. According to the skill this costs the user about 15 seconds and is the most reliable fallback. Claude then runs `quickdesign spy add <numeric-id>`.

Should the user be unable or unwilling to fetch the ID, Claude skips instead of looping. It explains that the brand can't be added in this turn and carries on with whatever parts of the original task don't depend on that brand.